Hundreds of tool outputs can pile up behind a Claude agent that loops for a long time, each one helpful when it arrived and unneeded later. They remain in history as `tool_result` blocks and consume the context window. The cue to act is conversation length: when individual conversations on Claude Platform start running long enough that their early results stop being relevant, add the approach that trims those stale blocks, context editing.